A mobile developer launches several new Claude Code sessions a day from agent view. She wants them to begin with her chosen effort level and fast mode setting, and she can never remember which values each command accepts.

Claude Code 2.1.299 added `/effort` and `/fast` in agent view. Used there, they set what new sessions start with, so she chooses before launching the next session.

Remembering values is unnecessary, too. In agent view, a bare `/model`, `/effort` or `/fast`, meaning the command typed with nothing after it, now opens a picker. She can type just this and choose from what appears:

```
/effort
```

The same goes for `/model` when she wants to pick a model and for `/fast` when she wants to set fast mode.